**Running `v2-examples.ts` in hello-world-v2**

`v2-examples.ts` is the TypeScript script of the hello-world-v2 example in anthropics/claude-agent-sdk-demos, which demonstrates the Claude Agent SDK V2 Session API (`unstable_v2_*`). After `npm install`, it is run with `npx tsx v2-examples.ts` plus a mode. `basic` runs a basic session, `multi-turn` runs a multi-turn conversation, `one-shot` shows `unstable_v2_prompt()`, and `resume` shows session persistence.

```bash
npm install
npx tsx v2-examples.ts basic
npx tsx v2-examples.ts multi-turn
npx tsx v2-examples.ts one-shot
npx tsx v2-examples.ts resume
```